A developer at a small payments startup wants to try a tutorial in which an agent reviews suspected fraud and records its decisions in a database. He has no budget for a paid cluster and needs to know what to prepare.

The tutorial is `CMA_with_mongodb_atlas.ipynb`, the MongoDB cookbook for Claude Managed Agents, Anthropic's hosted runtime for stateful, tool-using agents. It sits in the `managed_agents` directory of anthropics/claude-cookbooks. Besides `ANTHROPIC_API_KEY`, it needs `MONGO_URI` set to a MongoDB Atlas SRV connection string. An M0 free cluster works, so no paid tier is required.

The notebook uses Atlas as the system of record for its human-in-the-loop fraud-review agent, which writes decisions and an append-only audit trail to the same cluster. It also covers four retrieval patterns: vector, full-text, hybrid and graph.